The clinical-trial-protocol skill in Anthropic's life-sciences repository lays out four steps for managing protocol deviations. Root cause analysis investigates why a deviation happened. Corrective action is put in place to prevent it from recurring. Preventive action identifies and addresses potential deviations before they occur. Trend monitoring tracks deviation rates to identify systemic issues. On the analysis side, the skill notes that major deviations may exclude a participant from the per-protocol (PP) population.